The Claude mobile app on iOS or Android can connect with the device's system apps. From a conversation, Claude can draft messages, emails or calendar events and find locations. There is a limit to note: the mobile app drafts new messages, while reading an existing Messages thread and writing an Apple Note from it runs through the Claude desktop app's extensions on a Mac.